A multi-turn request to the Claude Messages API can be written from a shell as a YAML heredoc with `model`, `max_tokens` and `messages` keys:

```bash
ant messages create <<'YAML'
model: claude-opus-5-6
max_tokens: 1024
messages:
  - role: user
    content: Hello, Claude
  - role: assistant
    content: Hello!
  - role: user
    content: Can you describe LLMs to me?
YAML
```

Flags offer another route: `--model claude-opus-5-6`, `--max-tokens 1024` and one `--message` for each turn, such as `--message '{"role": "user", "content": "Hello, Claude"}'`. Both forms belong to the `ant` CLI's `ant messages create` command.